**Advice column: "My research agent writes long, and then it breaks"**

*My Python agent asks `claude-sonnet-5` for very long analyses and also uses tools. Long calls sometimes die, and follow-up calls get a 400. Where do I start?*

Begin with transport. Avoid a large `max_tokens` on a plain call, and use the streaming Messages API or the Message Batches API for long requests, especially those over 10 minutes. Batches suit shaky networks because you poll for results. For a single finished answer, the Anthropic Python SDK offers this pattern:

```python
client = anthropic.Anthropic()

with client.messages.stream(
    max_tokens=128000,
    messages=[{"role": "user", "content": "Write a detailed analysis..."}],
    model="claude-sonnet-5",
) as stream:
    message = stream.get_final_message()

print(next(block.text for block in message.content if block.type == "text"))
```

The last line selects the first text block for display. Do not build your tool-use history with a filter that narrow. With tool use, every `thinking` and `redacted_thinking` block from the assistant turn goes back exactly as received, even one with an empty `thinking` field. A mismatch can produce a 400 `invalid_request_error` containing "`thinking` or `redacted_thinking` blocks in the latest assistant message cannot be modified". The message starts with the position of the block at fault, such as `messages.1.content.0`.

Should you still need help, give Anthropic support the request ID of the failing call. Every response has one in its `request-id` header, in a form like `req_018EeWyXxfu5pfWkrYcMdjWG`, and an error body repeats it as `request_id`. On Claude Platform on AWS that ID is the secondary one, and it is still the one for Anthropic tickets.